When a TypeScript Claude Agent SDK program asks for structured output (JSON validated against a schema), the messages from `query()` need filtering before the data is used. A run can end in an error result instead of data, so the code should accept only a successful, non-error result message that actually carries the output. The guard that expresses this is:

```typescript
message.type === "result" &&
  message.subtype === "success" &&
  !message.is_error &&
  message.structured_output
```

Once all four parts hold, the program can work with `message.structured_output`.